**"Earlier in this session" in `/tasks`**

"Earlier in this session" is a row that Claude Code 2.1.319 added to the `/tasks` command. It lists subagents that have finished. From that row you can reopen a finished subagent and send it a message, and this works even after the subagent has left the list or you have restarted.